**One message in a billion, three seconds late**

A three-second delay affecting a single message among a billion in one day is the kind of fault that a South African bank's engineers would previously have let pass. Such faults are now looked into, according to Anthropic's customer story on the bank, Capitec. In this case the cause was identified after the environment was mapped, and the tool that did both the mapping and the diagnosis was Claude Code, a coding agent used by Capitec's engineers.